Instructions in your session agent's system prompt don't become the system prompt of the agents that a workflow (an agent-written program for running many agents) defines in Claude Managed Agents (beta). Those agents get the prompt the workflow wrote, together with the name and description it gave them. One that the workflow left unnamed receives a name from the server. The model does carry over, so they run on whichever model the session agent uses. Agents defined this way are called inline agents.